**Pre-built and custom Agent Skills**

Agent Skills come in two kinds. Pre-built Skills are supplied by Anthropic in the Claude API and give Claude specialized expertise for tasks such as creating documents, analyzing data and processing files. Custom Skills are ones that developers create to capture domain-specific expertise. Examples of building them are in the Agent Skills Cookbook, at https://platform.claude.com/cookbook/skills-notebooks-01-skills-introduction.